**Comparison: the three out-of-scope categories in the anthropics/claude-ai-mcp security policy**

SECURITY.md in the anthropics/claude-ai-mcp repository describes that repository's purpose in one sentence: "This repository is for announcements and community feedback about MCP integration in Claude.ai." MCP is short for Model Context Protocol. The same file has an Out of Scope heading with three entries, and they differ in what they concern and in where they send the reporter.

| Out-of-scope category | What it concerns | Destination named in the entry |
|---|---|---|
| Protocol issues | The MCP protocol specification | modelcontextprotocol/specification (https://github.com/modelcontextprotocol/specification) |
| Server issues | Third-party MCP servers | The server maintainer |
| General issues | Claude.ai security unrelated to MCP | None given |

The first two entries concern MCP but fall outside the policy's scope. A defect in the protocol specification belongs with the modelcontextprotocol/specification repository, which is a separate GitHub repository. A defect in an MCP server run or written by a third party belongs with whoever maintains that server.

The third entry runs the other way. It concerns Claude.ai but has no tie to MCP, and the policy excludes general Claude.ai security issues of that kind from its scope without attaching a redirect to the entry.

Set against the repository's stated purpose, the three exclusions cover the specification, other parties' servers and non-MCP Claude.ai security, none of which is the MCP integration in Claude.ai that the repository's announcements and community feedback address.